Shoppers using a store's chat widget abandon it if nothing happens for a few seconds. The developer would take a slower answer now over a quick answer that first waits for capacity.

With Claude's fast mode (`speed="fast"`), the approach is to fall back to standard speed: catch the rate limit error and retry without `speed`. Setting `max_retries` to `0` on the first request skips the SDK's automatic retries, so the error surfaces immediately. In Python with Claude Opus 5.5 on the Claude API:

```python
client = anthropic.Anthropic()
params = dict(
    model="claude-opus-5-5",
    max_tokens=1024,
    messages=[{"role": "user", "content": "Hello"}],
)
try:
    message = client.with_options(max_retries=0).messages.create(speed="fast", **params)
except anthropic.RateLimitError:
    message = client.messages.create(**params)
```

A zero retry count also disables retries for overloaded and internal server errors on the fast call, so production code should resend after those.